The `/corporate-legal:customize` skill in the corporate-legal plugin of Anthropic's claude-for-legal repository carries a guardrail titled "Flag internal inconsistency." If a requested change would leave the practice profile inconsistent, Claude is to flag the tension. The skill names two examples: the Public Company module turned off while "SEC counsel" is in the escalation chain, and an aggressive risk posture combined with a $25K materiality threshold.